At the end of each month, Tobias, a freelance bookkeeper who also handles promotion for a yoga studio, has to tell the owner where the ad money went and why two ads never ran. Pulling that together from separate platforms takes him most of an afternoon.

The marketplace listing for Social Ads by OG, a plugin for Claude that connects to TikTok, LinkedIn, Meta, Snapchat, Pinterest and Reddit ad accounts, names the areas it covers: "campaigns, budgets, rejected ads, pixels and paid social reports across platforms." Three of those match Tobias's job directly. Budgets show the spending side, rejected ads address the two that never ran, and the cross-platform paid social reports cover the monthly summary. Campaigns and pixels complete the list. That scope is the listing's own description of the plugin.